**I'm developing a Claude Code plugin inside a marketplace folder on my laptop. I've been raising the version number after every small edit so the changes show up. Is that really required?**

You can stop, provided two things are true: you added the marketplace from a local path, and the marketplace lists the plugin by a relative path. Claude Code then loads the plugin in place from its location inside the marketplace folder. Edits to the source directory take effect when you start the next session or run `/reload-plugins`, with no version bump.

The plugin's hook processes, MCP servers and LSP servers also see the source location. The `CLAUDE_PLUGIN_ROOT` value they receive points at your source directory, not at a cached copy.